# Exercises with solutions: scopes and session age in signing in with Claude

These problems cover signing in with Claude, which is in beta. A scope names something that the app asks for, and an ID token is the token that identifies the person who signed in.

**Problem 1.** A recipe app sends `scope` set to `email profile`. What is missing?

*Solution.* The `openid` scope. An ID token is issued only when `scope` includes it, and both `email` and `profile` depend on it. The corrected value is `openid email profile`.

**Problem 2.** A forum shows each member's name and has no use for an address. Write the smallest `scope` value.

*Solution.* `openid profile`. The `profile` scope puts the person's name in the ID token, while `email` would add their email address. The parameter itself can't be left out: `scope` is required and takes one or more sign-in scopes.

**Problem 3.** A developer has just created an app for sign-in and wants a refresh token. Is adding `offline_access` to the request the first step?

*Solution.* No. A new sign-in app begins with `openid`, `email`, and `profile` enabled. The developer first turns on **Offline access** on the app's **Permissions** tab, and then requests `offline_access`. The refresh token represents the other scopes in the request.

**Problem 4.** An app adds `max_age` to make people enter their Claude credentials again. Will that work?

*Solution.* It won't. Neither `max_age` nor `prompt=login` causes another sign-in to Claude. The app can still find out when the person last signed in by reading the `auth_time` claim.